While building a history screen for a property-management agent, a developer notices something uneven. A rarely edited note about a building's boiler shows changes from months ago, while a note rewritten daily shows nothing nearly that old.

Two retention rules for Claude Managed Agents memory stores (beta) explain it. A memory store keeps notes, called memories, across sessions, and each change to a memory writes an immutable memory version. First, every version is kept for 30 days, counted from when it was written. Second, the recent versions of a memory that is still live are always kept, however old they are. A memory that seldom changes may therefore retain history well past 30 days, because its most recent versions happen to be old ones. The history screen should count on 30 days for any version and treat older entries as possible, since the exception covers only a live memory's recent versions.